The plugin-settings skill in the plugin-dev plugin (anthropics/claude-plugins-official) marks its restart requirement as important: settings changes require a Claude Code restart, and hooks cannot be hot-swapped within a session. It asks plugin authors to document the procedure in the README, using text like this:

```markdown
## Changing Settings

After editing `.claude/my-plugin.local.md`:
1. Save the file
2. Exit Claude Code
3. Restart: `claude` or `cc`
4. New settings will be loaded
```